**One resume wasn't enough**

*I wrote a single `if` for `pause_turn`, and the continuation came back paused too. How should my Python code handle repeated pauses from a Skill?*

Use a bounded loop. `pause_turn` means the Claude Messages API paused a long-running Agent Skills operation. On each pass, exit if the stop reason is anything else. Otherwise append the response content as the assistant turn and call again with the container ID, the same Skills and the same code execution tool:

```python
max_retries = 10
for _ in range(max_retries):
    if response.stop_reason != "pause_turn":
        break
    messages.append({"role": "assistant", "content": response.content})
    response = client.messages.create(
        model="claude-opus-5-6",
        max_tokens=4096,
        container={"id": response.container.id, "skills": skills},
        messages=messages,
        tools=[{"type": "code_execution_20250825", "name": "code_execution"}],
    )
```

`skills` is the list from your first request. Dropping the ID starts a new container and loses earlier files.